Claude Opus 4.8, although legacy, carries a higher base price than the model that Anthropic suggests as its replacement. Its rates are $5 per million input tokens and $25 per million output tokens. Claude Opus 5.6, the current Opus model, is billed at $4 for input and $20 for output per million tokens. The newer model is therefore $1 lower on input and $5 lower on output for each million tokens.